`status: success` on a Canva autofill job means only that Canva accepted the request and produced a design, according to the canva-creator skill in Anthropic's small-business plugin. It says nothing about whether the design holds the right images. When an `asset_id` is empty, stale or wrong-typed, the job still reports success and the design shows default placeholder graphics. The skill's gotchas file says the only way to know is to export the design and look at the rendered output.